`/mnt/memory/` isn't a general-purpose working area in self-hosted Claude Managed Agents sandboxes (beta). Outside the directories of the attached memory stores, paths under it are not scratch space, and the outcome of writing there depends on the tool. The worker's file tools refuse the write. A file that a shell command puts in such a location is never synced to any memory store.